Priya is a patent agent at a small firm. She already uses Claude for everyday writing, and she would like to do her patent work in the same conversation instead of moving between separate windows. Her question is whether Claude can be hooked up to a service built for patents.

The Claude marketplace lists a plugin called Solve Intelligence, under the tagline "Search, draft, and chart patents." A plugin here is an add-on that links Claude to an outside service, and this one connects Claude to Solve Intelligence so that patent workflows can be carried out directly in Claude. That matches what Priya wants, since the work stays where she already is. To get it, she opens the listing at claude.com/marketplace/plugins/solve-intelligence and selects "Add to Claude," a link that opens in a new tab.